**One token for many groups, under a name the organization picks**

An organization that wants Claude Tag to work across several GitLab groups with a single token, and wants to choose the name shown on Claude's comments and issues, gets both from a service account and its personal access token, which is why that setup is recommended. The alternatives do work in the connector's token field, but reach only one group or one project and carry a GitLab-generated bot name. Those alternatives are group access tokens and project access tokens.